A platform engineer at a travel-booking company has a script that pulls the company's Claude rate limits and sorts them by kind for a capacity report. Once the script calls the Admin API with Claude API version `2026-10-21`, its filtered queries still work, but the sorting step finds no value to sort on.

The response field was renamed. In `2026-10-21`, `group_type` is no longer returned, and the value is at `group.type`, meaning the `type` key inside a `group` object. This holds for listing organization rate limits, for listing workspace rate limits, and for the response to setting a workspace's rate limits.

Only the response side changed. The `group_type` query parameter on the rate-limit list endpoints keeps its name, so a global search-and-replace would wrongly alter the filter. The engineer should edit the code that reads results and leave the request parameters alone.